A scheduler who accepts a convincing but flawed schedule discovers the broken constraint on the shop floor, and by then the report has caused a problem it was supposed to report. That is the argument Anthropic's Claude for Manufacturing plugin gives for a deliberate hard line. Its reasoning is that an optimal shop schedule is a matter of constraint optimisation, and that a language model given the job will quietly violate constraints while looking plausible. For this reason `reschedule-scope.md`, in the plugin's daily-production-report skill, states in bold: "This is not finite-capacity scheduling."